`Error: claude native binary not installed` is fixed by completing the npm install of Claude Code. Three other npm messages have their own handling. `npm skipped the install script` is an npm 12 install issue. `npm error code ENOTEMPTY` during an update or reinstall is cleared by removing the leftover package directory. For `Native package "<name>" not found in full` during an npm install or update, free up space if the disk is full, then run the install again.